**We denied `aws-external-anthropic:CreateFile` and `aws-external-anthropic:CreateBatchInference` on our Claude Platform on AWS workspace. That shuts off files and batches entirely, right?**

No, it shuts off creation only. Those two IAM actions cover `POST /v1/files` and `POST /v1/messages/batches`. The get, list, cancel and delete operations have their own actions, and a Deny statement affects them only if it lists them too.

As an example, a role holding `AnthropicInferenceAccess` alongside your Deny keeps the `Get*` and `List*` wildcards. It can therefore still use `GetFile`, which includes downloading file content, and `GetBatchInference`, which includes downloading batch results. That managed policy also grants `CancelBatchInference` and `DeleteBatchInference`. Add any of these actions to the Deny statement if you want them blocked on the workspace.